When `octocat` pushes to `main` in `your-org/your-repo` and the `CI` workflow requests a token for the audience `https://api.anthropic.com`, the details of that GitHub Actions run travel with the token:

```json
{
  "iss": "https://token.actions.githubusercontent.com",
  "sub": "repo:your-org/your-repo:ref:refs/heads/main",
  "aud": "https://api.anthropic.com",
  "repository": "your-org/your-repo",
  "repository_owner": "your-org",
  "ref": "refs/heads/main",
  "sha": "abc123...",
  "workflow": "CI",
  "actor": "octocat",
  "event_name": "push"
}
```

These name-value pairs are the claims of GitHub's decoded identity token. They are the material that your Anthropic federation rule checks when the run authenticates to the Claude API with Workload Identity Federation.